**Q: I'm starting to write a mod for Claude Code and I keep seeing "events" and "the mods API" mentioned together. Are they the same thing?**

They are two halves of how a mod works. Events determine when one of your hooks runs. The mods API is what the hook calls once it is running, the set of methods through which a Claude Code mod acts. With it, a mod can add commands and tools, call a model, run work on a timer between events, message other sessions, and reach the file system, processes and the network.

For example, `session.start` is an event, and `$.command.register` is a mods API method that you call from the hook handling that event:

```javascript
on('session.start', async ($, e, next) => {
  await $.command.register({ name: 'standup', description: 'Summarize what changed today' })
  return next(e)
})
```